A developer at a small dental practice has used a phone service before, but it only sent appointment reminders and login codes outward. When a patient texted back "Can I move it to Thursday?", nothing read the reply. She asks whether anything handles the answer coming back.

AgentPhone, a connector in the Claude marketplace, describes itself as built for that case. Its listing contrasts it with traditional telephony APIs built for one-way alerts and OTP (one-time password) codes, and says AgentPhone is built for two-way conversation. By the listing's account, an agent can read an incoming text thread or handle a live call, understand it, and respond in context, just like a person would. For the patient's text, the relevant listed tools are `get_conversation` and `send_message`.